For a launch or a seasonal offer, a Shopify merchant may want a promotional or repeat-purchase email campaign written around one product, collection or storefront URL. Permission-based drafts of that kind, along with work on segments, offers and copy, come from a skill in the Claude marketplace plugin Shopify Sales & CRO Skills - Automations.app. The skill is shopify-email-campaigns.